Rafael builds an expense-tool integration in which an agent gets an uploaded receipt and a code repository. After wrapping up a session, he wants to note which file and which branch were attached, and he currently keeps that in a side table.

Archive Session, the Claude Managed Agents beta endpoint `POST /v1/sessions/{session_id}/archive`, returns the session with a `resources` list. In the example response the entries have IDs prefixed `sesrsc_` and come in two types. The `file` resource has a `file_id` and a `mount_path`, here `/uploads/receipt.pdf`. The `github_repository` resource has a `url`, a `mount_path` and a `checkout`, shown in this excerpt:

```json
{
  "mount_path": "/workspace/example-repo",
  "type": "github_repository",
  "url": "https://github.com/example-org/example-repo",
  "checkout": {
    "name": "main",
    "type": "branch"
  }
}
```

Rafael's code checks each entry's `type` and then reads the fields that belong to it.